**I bought usage credits for my Claude Pro account, but the warning that I'm near my usage limit is still on screen. Did I get cut off anyway?**

That warning alone doesn't mean you've been cut off. On Pro, Max, and Ultra plans, the notification about approaching your usage limit can linger briefly at the moment Claude switches you to usage credits, the pay-as-you-go balance that covers usage beyond your plan's limits. Provided usage credits are enabled and you have funds available, send your next request. It goes through on usage credits, and the notification then changes to "Now using credits." Your work continues.